**Q: I'm playing with the AskUserQuestion HTML previews demo for the Claude Agent SDK, and some questions come back with cards that have no preview at all. Did I break something?**

Nothing is broken; that's how the demo is meant to work. It runs with HTML previews enabled for `AskUserQuestion`, the tool Claude uses to ask clarifying questions, but a preview is not attached to every option. Claude adds one where seeing the choice helps, as with color palettes or layout choices. For yes/no questions and plain text picks it leaves the preview out.

The demo's React client is written for both situations. An option with a preview becomes a card with a preview box, while an option without one shows only its label and description.